**Did my failed Create a plugin call actually create anything?**

Create a plugin in the Claude Platform Plugins API returned a 500. What's the way to check whether the plugin got stored?

**Answer:** Send the create again and read the response. A marketplace normally holds only one plugin with a given name, so the second response tells you what happened to the first request.

Success means that the first attempt almost certainly stored nothing. A `409 plugin_name_taken` means that the name is in use, and you then check whether your own attempt made that plugin. Any other response is handled by the usual failed-upload rules for its status.

One error is an exception: after a `503` with `error_code: "registration_pending"`, the plugin was created, so upload the files as a version of `details.plugin_id` instead of repeating the create.